# Prompt review: a Claude press release draft with no checks

**Submitted prompt** (`{{DOCUMENTS}}` is replaced with product briefs and market reports):

```text
Draft a press release for our new cybersecurity product, AcmeSecurity Pro.
<documents>
{{DOCUMENTS}}
</documents>
```

**Comment 1: nothing limits where the facts come from.** The prompt supplies documents yet never says they are the only permitted material. Please apply external knowledge restriction, which means telling Claude in so many words to work from the provided documents and not from its general knowledge.

**Comment 2: the claims can't be audited.** A reader of the draft has no trail from a statement to its evidence. Asking Claude to cite quotes and sources for each claim creates that trail and helps against hallucination, the generation of text that is incorrect or at odds with the context.

**Comment 3: add a verification pass.** Claude can check its own response after writing it. For every claim it looks for a supporting quote, and any claim without one must be retracted. Empty brackets show the reviewer where something was cut.

**Revised prompt:**

```text
Draft a press release for our new cybersecurity product, AcmeSecurity Pro, using only information from these product briefs and market reports.
<documents>
{{DOCUMENTS}}
</documents>

After drafting, review each claim in your press release. For each claim, find a direct quote from the documents that supports it. If you can't find a supporting quote for a claim, remove that claim from the press release and mark where it was removed with empty [] brackets.
```

**Comment 4: an optional follow-up turn.** The draft can also go back to Claude as the input to a second prompt asking it to verify or expand on what it said. This is iterative refinement, and it can catch and fix inconsistencies.